An associate on an acquisition faces a very large stack of the target company's contracts. Her firm already uses software that pulls clauses out of documents in bulk, and she does not want that work done twice, though she does want the results checked.

The Corporate Legal plugin in the Claude marketplace includes a component for this, called ai-tool-handoff. Its listing says the component detects when Luminance, Kira, or a similar bulk-review tool is in use. It then hands the high-volume clause extraction off to that tool and performs quality assurance (QA) on the output that comes back. The QA follows a trust level, which is set in a configuration under `~/.claude/plugins/config/`. In the associate's case, the firm's existing tool would do the extraction, and ai-tool-handoff would check its output according to that configured trust level.